Messages that are still readable through Get chat messages do not show that a claude.ai chat is intact. If the chat came from a classic project that was upgraded, its cloud session may be among the owner's sessions, most of which moved to the new project. Delete project can take some of them. The chat then survives, but it may accept no further messages, and content held only by the session can be lost. In the Compliance API for Claude Enterprise, getting rid of the chat itself is the job of Delete chat.